Developers with API accounts who wanted agents able to improve themselves got a new option on May 6, 2026. On that date Anthropic's Claude changelog published an entry titled "Build self-improving agents with dreaming in Claude Managed Agents." The capability named in that title, dreaming, arrived as a research preview and helps a managed agent learn from sessions that it has already run.